**Polished but ungrounded briefings**

A briefing can read well and still be unreliable: tidy structure and fluent prose, but facts that are vague, probably wrong, or qualified with "as of my training data" and "I don't have current information about…". Ask for a specific like a company's Q4 revenue and no confident answer comes back. The cause is missing lookup ability, which a good system prompt does not supply. Anthropic's agent-sdk-workshop guided demo shows this at Stage 0, where a Claude Agent SDK (Python) agent on `claude-sonnet-4-6` runs without tools.